**Q: Mounting two repos on one session, and both define a skill called `release-process`. Which one wins? Will it error?**

Neither replaces the other. In Claude Managed Agents (beta), when a skill from one mounted GitHub repository shares its name with a skill from another mounted repository, both are available, and the agent receives each with its own path. The same rule covers a repository skill whose name matches a skill attached through the agent's `skills` array (`Skills` in C# and Go). Repository skills work alongside attached skills, so one session can combine pre-built Anthropic skills, uploaded custom skills, and skills discovered under `.claude/skills`.